Three events cover agent-to-agent messaging and thread creation on the Amazon Bedrock session stream of Claude Managed Agents (beta). `BetaManagedAgentsAgentThreadMessageReceivedEvent` is a delivery event written to the target thread's input stream when an agent-to-agent message arrives. `BetaManagedAgentsAgentThreadMessageSentEvent` is an observability event emitted to the sender's output stream. `BetaManagedAgentsSessionThreadCreatedEvent` goes to the parent thread's output stream when a child thread is created, so clients observing the session see it.